# Design note: wrapping administrative calls of the Anthropic TypeScript SDK

An internal admin tool will wrap several namespaces of the Anthropic TypeScript SDK client, `client`. A single generic create, read, update and delete interface was considered and rejected, because the resources have different method sets.

**The organization has one direct method.** `client.organization.retrieve()` accepts no arguments and reads GET /v1/organizations/me into an `OrganizationInfo`. A generic `get(id)` signature would not fit it.

**External keys have a sixth method.** Under `client.organization.externalKeys`, `create` posts to /v1/organizations/external_keys and `list` sends GET there, returning an `ExternalKeysPageCursor`. `retrieve(externalKeyID)` uses GET, `update(externalKeyID, { ...params })` uses POST, and each returns an `ExternalKey`. `delete(externalKeyID)` uses DELETE and returns an `ExternalKeyDeleteResponse`. The extra method is `validate(externalKeyID)`, a POST to /v1/organizations/external_keys/{external_key_id}/validate whose result is an `ExternalKeyValidateResponse`.

**Federation issuers are archived.** `client.organization.federation.issuers` handles `FederationIssuer` objects at /v1/organizations/federation_issuers. It offers `create` (POST), `retrieve(federationIssuerID)` (GET), `update(federationIssuerID, { ...params })` (POST) and `list` (GET, returning a `FederationIssuersPageCursor`). The SDK's API reference lists `archive(federationIssuerID)` in place of a delete method, so the tool labels that action "Archive".

**Action URLs have one method, nested under user profiles.** It lives outside `client.organization`, requires a profile ID and returns a `UserProfileActionURL`.

The tool exposes these four calls as named functions:

```ts
client.organization.retrieve();
client.organization.externalKeys.validate(externalKeyID);
client.organization.federation.issuers.archive(federationIssuerID);
// POST /v1/organizations/federation_issuers/{federation_issuer_id}/archive
client.userProfiles.actionURLs.create(userProfileID, { ...params });
// POST /v1/user_profiles/{user_profile_id}/action_urls
```

Of these four, only the action URL call takes a parameters object.